Which Java types does a developer need for strict tool use with the Claude API? The answer starts with the endpoint. The feature is not in beta, so the work happens on `client.messages()` with the non-beta `MessageCreateParams` from `com.anthropic.models.messages`. The two key types that the Anthropic Java SDK provides for it are `Tool` and `Tool.InputSchema`.